Miriam Soto's coworker shared a plugin catalog from a personal repository and named it `claude-community` so it would look familiar. After she added it, Claude Code stopped loading the catalog and the plugins she had installed from it, showing "Marketplace is registered from an untrusted source".

Claude Code sorts marketplaces, the catalogs it fetches plugins from, into official, community, and third-party tiers by name. Official names such as `claude-plugins-official` and community names such as `claude-community` are accepted for marketplaces sourced from `github.com/anthropics/` repositories. When an added marketplace uses one of those names but its source lies outside `github.com/anthropics/`, Claude Code refuses instead of warning: it stops loading both the marketplace and its installed plugins. Running `claude plugin marketplace list` in the shell shows Miriam the source each marketplace was added from.